When a plugin action stops in the developer portal for Anthropic's directory because of GitHub access, the remedy depends on what is missing. If your linked account lacks write access, a repository admin has to grant it before you retry, and the portal describes this case as **The connected GitHub account can’t push to this repository**. If no account is linked in the Claude organization you're submitting from, use the **Connect GitHub** option inside the message and retry. That second message reads **GitHub isn’t connected for this Claude organization**.